Returning to an earlier task, or keeping several going in parallel, works in VS Code because the Claude Code extension stores every conversation with Claude as a session. To pick one up again, open **Session history** from the top of the chat panel and choose the conversation. When that button is missing from view, the alternative is the sessions list, which the Claude icon in the Activity Bar opens.